Offboarding, in Enterprise Frontier Safeguards (EFS) for customer traffic (beta), is how a company that serves Claude ends EFS for one of its customers. EFS keeps a customer's safety data in a bucket that the company or the customer holds. Ending it involves moving the customer's traffic, removing the mark that shows the customer as eligible, or deleting the user profile, which is the API record that lets Anthropic tell that customer's requests apart from others.